Three nights in a row, the pipeline that updates a weather-alert agent for sailing clubs has failed on an API error. The developer believes that the configuration is valid and suspects a bug. Her draft report reads "apply is broken" and nothing more.

The failed run's output already has the details that the report lacks. When the API returns an error, the Anthropic Terraform provider (in beta) reports four things: the error's message, its type, the endpoint, and the request ID. She can copy them from the pipeline log.

Problems go to the provider's GitHub repository, as an issue opened at https://github.com/anthropics/terraform-provider-anthropic/issues. The issue should include the request ID. Before pasting any other part of the log, she checks it, because plan output in CI logs shows configured values, such as the agent's system prompt, unless they are marked as sensitive.